**Q: Our ad group names are a mess and nobody can make sense of them during analysis. Does the Automations.app plugin for ChatGPT Ads have anything for structure?**

It does. The skill to look at is `ad-group-architecture`, part of OpenAI Ads Optimizer by Automations.app, a plugin in the Claude marketplace with educational skills for OpenAI ChatGPT Ads. According to Automations.app's listing, this skill creates a clean hierarchy with three qualities: meaningful themes, distinct destinations and analysis-friendly names. The naming part speaks to your problem directly, while the themes and destinations address how the hierarchy is organized. It is one of the plugin's 19 skills, which are independent and not affiliated with or endorsed by OpenAI.